**Invalid and expired tokens: codes 3 and 10**

An invalid JSON Web Token (JWT) and an expired one have separate `AuthResult` codes in the Zoom Windows SDK, according to the partner-built Zoom plugin in Anthropic's knowledge-work-plugins repository. Code 3 reports an invalid token, is answered by regenerating it, and carries the name `AUTHRET_JWTTOKENWRONG`. Code 10 reports that the token has expired, is answered by generating a fresh one, and carries the name `AUTHRET_JWTTOKENEXPIRED`.